**Q: Two five-digit codes turned up in our Zoom web SDK logs, 10000 and 13208. What are they?**

They are unrelated errors from two different ranges in the Zoom Meeting SDK for Web, and both appear in the error reference of the Zoom plugin in Anthropic's knowledge-work-plugins repository.

Code 10000 is SDK_VERSION_UNSUPPORTED, in the SDK Version range (10000+). The SDK version you are running is no longer supported, and the solution is to upgrade to the latest SDK version.

Code 13208 is UNABLE_JOIN_ENDED_SIMULIVE, in the Simulive range (13000+), which covers the webinars Zoom calls simulive. It means the simulive webinar has ended, and an ended simulive webinar cannot be joined.